Create Plugin Version (`POST /v1/organizations/plugins/{plugin_id}/versions`) in the Claude Plugins API stores an uploaded version of a Plugin and makes it the version served to the organization's members. There is one exception: if the Plugin's served version has been pinned, the new upload does not become the served one. The response contains only the stored version, so a caller reads the Plugin back to learn which version it serves. The endpoint is limited to Claude Enterprise organizations and excludes Claude Console organizations and any with HIPAA readiness enabled.